**Standalone Claude Console org: which key for the Compliance API?**

*No parent organization above us. Does that make us a small Enterprise tenant, and what do we authenticate with?*

It doesn't. A standalone Claude Console organization, meaning one with no parent organization, is not part of a Claude Enterprise tenant. It uses Admin API keys for the Compliance API. Send requests to `https://api.anthropic.com` with the key in the `x-api-key` header, and include `anthropic-version` every time. A key carrying the `read:compliance_activities` scope can read the Activity Feed of organization events at `GET /v1/compliance/activities`. The content endpoints for chats, files, projects, project attachments, and sessions serve Claude Enterprise data only.